A team whose service has no alert rules yet receives a suggested starter set during oncall setup, and each threshold in it carries the label "(proposed)". Turning past resolved incidents into playbooks with hit and miss counts is offered too, but only at the end of setup and only after a consent question, since it is opt-in. Scheduled routines are offered at that same closing point. All of these come from `oncall-init`, a skill of Anthropic's claude-tag-oncall plugin.